**`RBACGroup` object**

`RBACGroup` is the object returned by the Claude API's Get RBAC Group endpoint, `GET /v1/organizations/rbac_groups/{rbac_group_id}`, which is available to Claude Enterprise organizations only. It describes one RBAC (role-based access control) Group. The example 200 response has seven fields: `id`, `created_at`, `name`, `role_ids`, `source_type`, `type` and `updated_at`.

```json
{
  "id": "rbac_group_012rppKaSVsmTo6NqRDXQXNF",
  "created_at": "2024-10-30T23:58:27.427722Z",
  "name": "Engineering",
  "role_ids": [
    "rbac_role_016J8xVtKpDq3Wy9ZmN2hR4s"
  ],
  "source_type": "direct",
  "type": "rbac_group",
  "updated_at": "2024-10-30T23:58:27.427722Z"
}
```